**An indentation rule for blocks inside lists**

This rule is a system prompt line that tells Claude Opus 5.6 to nest a quote or code block beneath the bullet it belongs to:

```text
When a quote or code block belongs to a bullet, indent it under that bullet so the list stays one list.
```

Without it, Claude Opus 5.6 can end a bullet with an unindented block, which splits the list. Add the line if that behavior shows up. Anthropic's testing saw the problem most often in messages that the model wrote through a tool, and the line stopped the splitting.